Visitors to a used-bookstore site type a title, and an agent searches the shop's shelves through the shop's own lookup function. The developer's click handler posts the visitor's question and then begins listening for activity.

For a Claude Managed Agents client that serves custom tools (functions the client executes) over a live stream with the basic loop, the order is reversed. The stream opens first, and the `user.message` is sent only once the stream is live. In TypeScript:

```typescript
const stream = await client.beta.sessions.events.stream(session.id);
await client.beta.sessions.events.send(session.id, {
  events: [
    { type: "user.message", content: [{ type: "text", text: "Any atlases in stock?" }] },
  ],
});
```

The client then reads events with `for await (const event of stream)`. The more robust Managed Agents reference custom tool loop differs: it reads the session's history when it starts, and the message is sent before that loop begins.